Franklin Templeton Funds and Insights is a plugin listed in the Claude marketplace. It lets a user explore three kinds of public Franklin Templeton material: fund information, links to fund documents, and published investment insights. Once it is added to Claude, a user can ask about a fund or product, find the documents that are available, or search recent investment research.